**`claude_project_file_bulk_deletion_audit_truncated`**

The `claude_project_file_bulk_deletion_audit_truncated` activity (object `ClaudeProjectFileBulkDeletionAuditTruncated`) belongs to Claude's Compliance API feed, `GET /v1/compliance/activities`. It records that a bulk request to delete files from a Claude project failed with more files requested than were individually recorded in the audit log. Besides `claude_project_id`, it carries two numbers: `requested_count`, the total number of files the request asked to delete, and `audited_count`, the number of files that received an individual audit record.